An install count of 171,244 appeared on one plugin's page in the Claude marketplace on claude.com. That figure belonged to Commit Commands, the plugin that streamlines git workflows with commands for committing, pushing and opening pull requests and that generates commit messages with AI.